**A role that looks empty in the template**

A brewery group's engineer wrote a script that reads the inline `Policies` list of each IAM role in a CloudFormation template. Run against the setup for a Claude-based tasting-notes writer, it reports no storage permissions for two roles.

The template sets up a customer-held Amazon S3 bucket for Enterprise Frontier Safeguards (EFS) on Claude Platform. For the transcripts role and the review role, the S3 and KMS grants sit in standalone `AWS::IAM::RolePolicy` resources, so the script has to parse those too.

```yaml
TranscriptsRolePolicy:
  Type: AWS::IAM::RolePolicy
  Properties:
    RoleName:
      Ref: TranscriptsRole
    PolicyName:
      Fn::Sub: "anthropic-efs-transcripts-${BucketName}"
```

`ReviewRolePolicy` has the same resource type, refers to `ReviewRole`, and is named `anthropic-efs-review-${BucketName}`. Both policy names end in the bucket's name.